**Removals under preserved thinking**

Preserved thinking treats a deletion like any other edit: once content has been sent to the Claude API, taking it out of an earlier turn invalidates the `thinking` blocks that follow. Three typical removals are a per-turn reminder that is injected and later stripped, old tool results trimmed afterwards, and media dropped by a size cap. Each leaves a conversation different from the one in the blocks' `signature`. Models that apply the check include Claude Mythos 5.2, Claude Fable 5.1 and Opus 5.5+.